**`use_bedrock`, `use_vertex`, and `use_foundry` inputs**

`use_bedrock`, `use_vertex`, and `use_foundry` are optional inputs of the Claude Code GitHub Action that route inference through your own cloud account. They select Amazon Bedrock, Google Cloud's Agent Platform, and Microsoft Foundry, in that order. You set the one for your provider to `"true"` and complete that provider's setup:

```yaml
- uses: anthropics/claude-code-action@v1
  with:
    use_bedrock: "true"
```

With none of them set, the action calls the Claude API directly using your API key or OAuth token.